A freelance developer, Kwame, is wiring a chat box on an online store to an agent. His first draft posts the shopper's sentence as a bare string field, and he suspects the shape is wrong.

Claude Managed Agents takes that input through the beta Send Events endpoint, `POST /v1/sessions/{session_id}/events`. Its body has an `events` array, and a shopper's message is one entry of type `user.message`. The words themselves sit inside a `content` array as a text block, an object with `type` set to `text` and the sentence in `text`:

```json
{
  "events": [
    {
      "content": [
        {
          "text": "Where is my order #1234?",
          "type": "text"
        }
      ],
      "type": "user.message"
    }
  ]
}
```

Kwame's fix is two layers of wrapping: the sentence goes in a text block inside `content`, and the `user.message` event goes inside `events`.